Ivan's organization pushes managed settings that give Claude Code a one-hour cache lifetime. He works in short, nonstop bursts and wants to test whether the shorter lifetime suits him better, without hunting down every place where the longer one is configured.

One environment variable settles it:

```bash
FORCE_PROMPT_CACHING_5M=1 claude
```

`FORCE_PROMPT_CACHING_5M=1` forces the five-minute time to live (TTL) on Claude Code's prompt cache for both request buckets: the main conversation and everything else, such as subagents and compaction. It comes first in the order of precedence, ahead of the per-bucket environment variables and settings, a subagent's `cacheTtl`, and `ENABLE_PROMPT_CACHING_1H=1`.

It is meant for debugging cache behavior, comparing the two TTLs, or overriding a longer TTL set in managed settings. Ivan's comparison is worthwhile because the one-hour TTL charges more for cache writes, and sessions that never idle past five minutes leave the extra lifetime unused.